**Q: Can I make Claude Code refuse to launch if its sandbox is broken? I don't want it falling back to running Bash commands with no isolation.**

Set `sandbox.failIfUnavailable` to `true`. It's a Boolean that defaults to `false`. When `sandbox.enabled` is `true` and the Bash sandbox can't start, either because the platform doesn't support it or because the dependency check fails, Claude Code exits with an error at startup.

```json
{
  "sandbox": {
    "enabled": true,
    "failIfUnavailable": true
  }
}
```

The key has an exception. In an Anthropic-hosted environment, Claude Code can start anyway and run commands unsandboxed even with `failIfUnavailable` set to `true`, so it doesn't guarantee a startup failure there.